**Zoom Team Chat limits in build-zoom-team-chat-app**

The build-zoom-team-chat-app skill, part of the partner-built Zoom plugin in Anthropic's knowledge-work-plugins repository, lists four limits for Zoom Team Chat. Message length is limited to 4,096 characters and file size to 512 MB. A channel can have up to 10,000 members, and a user can have up to 500 channels. The skill presents these values in a table headed Limitations.